At a podcast-editing company, requests to Claude carry nothing that says which production house sent them, and staff experiments share an organization with client traffic. The CTO wants to offer some production houses a no-retention option and asks what has to exist beforehand.

Offering zero data retention (ZDR) to end customers has three prerequisites:

* **An organization for end-customer traffic.** The company's own usage might need a separate organization, so the staff experiments deserve a check.
* **A user profile ID on requests** for the end customers who are offered ZDR. The team creates user profiles, attributes requests to them, and then checks its traffic. On a cloud platform, it also checks what to link first.
* **An admin who can accept the terms.**

The work can overlap: the company can get the terms before the organization and the user profile IDs are fully set up.